**One bash call, step by step, in a Claude Managed Agents self-hosted sandbox**

Suppose an agent in Claude Managed Agents (beta) has been asked to count the error lines in a log file. Its environment is a self-hosted sandbox, meaning that the isolated workspace for commands and files runs on your infrastructure. A program that you run, the worker, does the executing.

1. **Claude chooses the tool.** This happens on Anthropic's side. Self-hosting the sandbox doesn't move the model to your machines.
2. **The worker runs the command.** Bash and file tool calls execute on your host, inside your network, as do any custom tools that the worker serves. The log file and the running process remain there.
3. **The worker returns the output.** The result travels to the Managed Agents service, which Anthropic operates, because the model has to receive it. If the command prints log lines, those lines reach Anthropic.
4. **Claude picks the next tool.** If it is web search or web fetch, the call runs on Anthropic's side, outside the sandbox. If it belongs to an MCP server, Anthropic makes that connection, and the worker doesn't.

Besides tool results, the conversation history, skills and memory stores reach Anthropic under either environment type. The worker syncs memory stores, which are downloaded to `/mnt/memory/`. On Claude Platform on AWS and Claude Models on Google Cloud (Anthropic managed), memory stores work only in cloud environments.

Had the same task run in an Anthropic-managed cloud environment, the sandbox's files and state would have reached Anthropic too. The compliance coverage of Managed Agents and the length of time it keeps conversation history are the same for both options.